## Keeping a web page away from the browser host's files

Files on the browser host become readable by the page being browsed once uploads are available to the model. A developer using the Anthropic TypeScript SDK's beta browser toolset (`browser_toolset_20260801`) should therefore pick one of two setups. If the task has no need to attach files, keep the upload member disabled, which is its default. If the task does need it, supply a `filePolicy`, the check that judges upload calls ahead of the driver. The member that creates this exposure is `file_upload`.